Restaurants submit their menus as PDF files to a food ordering site, which wants diners to tap a dish right on the menu page. The developer sends each PDF to the Claude API, asks for a box around every dish, and finds no scale factor that places the boxes correctly.

PDF pages are rasterized, meaning turned into pixel images, on the server at sizes the developer doesn't control. Claude's coordinates refer to those images, so they can't be reliably mapped back to the page.

The site should rasterize each page itself and send the result as an image. Choosing a size within the called model's limits avoids any resize: 2576 px and 4784 visual tokens for Claude 4.7 and later, 1568 px and 1568 tokens for other models. The prompt should ask for absolute pixel coordinates, which then match that known page image directly.